**Do memory directories need a host bind mount?**

Memory changes made inside a disposable per-session container reach the store without any host volume. In Claude Managed Agents (beta) self-hosted sandboxes, Anthropic holds the memory stores, and the `EnvironmentWorker` running in the container sends changed files up ahead of the sandbox's exit. Once the container is discarded, no cleanup remains to be done. No bind mount is therefore required. The image does have to provide a `/mnt/memory` that the worker can write to.